To change Claude Code's configuration on the local computer without leaving Claude Desktop, users could open Settings and look under Claude Code, starting with v18.19841.1 on 2026-12-01. That release added editing of the computer's `settings.json` there. The feature was not offered where a HIPAA restriction applies, where `allowedWorkspaceFolders` is set, or in third-party deployments, which run Claude Desktop with a third-party provider.